**Project instructions in Claude**

Project instructions define how Claude should respond within a Claude project. They can specify tone, expertise level, response style and desired outcomes, or simply give more context about what the project is meant to achieve. An instruction might ask Claude to use a more formal tone, or to answer from a specific perspective targeting a specific industry. After the instructions are saved, they apply to every chat in the project, and they work alongside the user's preferences.